**Q: I'm about to run the recalculation script that Anthropic's dcf-model skill relies on. How do I read what it prints, and will it tell me which cells are broken?**

It will. The `recalc.py` script, from the `xlsx` skill used by the dcf-model skill in anthropics/financial-services, returns JSON. The `status` field is either "success" or "errors_found", `total_errors` is the total error count, and `total_formulas` is the number of formulas in the file. When errors are found, `error_summary` gives a `count` and cell `locations` for each error type:

```json
{
  "status": "errors_found",
  "total_errors": 2,
  "total_formulas": 42,
  "error_summary": {
    "#REF!": {
      "count": 2,
      "locations": ["DCF!B25", "DCF!C25"]
    }
  }
}
```

Here two #REF! errors sit in cells B25 and C25 of the DCF sheet.